**Q: My agent rated A-2201 "Strong" in the Agent SDK workshop's account-intelligence breakout. My prompt seemed reasonable, so what went wrong?**

A "Strong" rating is the typical result of a surface-level system prompt such as this one:

```
You are an account intelligence assistant. When asked about an account, summarize its health and recommend next steps.
```

With that prompt, the agent in Anthropic's Agent SDK workshop (anthropics/agent-sdk-workshop) typically summarizes the account record for A-2201 (Pelledryn Data Sciences), recommends a standard renewal and suggests bundling an expansion conversation. The answer is wrong because the agent never checks the interaction history or the sales playbooks. It therefore misses that the executive sponsor is leaving, which the `kb-churn-signals` playbook ranks as the #1 leading indicator of churn.